Six months after a veterinary clinic chain replaced its scheduling assistant, an engineer wants the name of the old link that once carried agent traffic to the appointments server. A teammate retired it and assumes that the entry is gone.

That link was an MCP tunnel, the Claude Platform feature (in research preview) that routes traffic to MCP servers running in a private network. Retired tunnels are archived, and archived tunnels stay viewable in the Claude Console. Go to `platform.claude.com/workspaces/default/resources/mcp-tunnels`, select the workspace that holds the tunnel in the sidebar's workspace picker, and filter the list by **Archived** or **All**. The old tunnel appears under either filter.

Seeing the entry does not make it usable. Archiving is permanent, and this tunnel stopped accepting connections when it was archived.